**Q: Can a single Anthropic client in Go take both a specific tracer provider and a content mode, or is it one OpenTelemetry option per client?**

You can pass both in the same constructor call. `anthropic.NewClient` in the Anthropic Go SDK accepts the OpenTelemetry options side by side:

```go
client := anthropic.NewClient(
    option.WithTracerProvider(provider),
    option.WithOpenTelemetryTracesContentMode(option.OpenTelemetryContentModeContent),
)
```

The first option gives this client its OpenTelemetry tracer provider. The second sets the traces content mode for the client, here to the value `option.OpenTelemetryContentModeContent`. In this snippet, `provider` is a tracer provider you built earlier, for example with `sdktrace.NewTracerProvider(sdktrace.WithSyncer(exporter))`.